A legal operations manager is deciding whether one tool can support the varied inquiries his department handles, from padded expense claims to bullying complaints. He asks which kinds of case come with a ready list of evidence to collect.

Four kinds do in the employment-legal plugin of Anthropic's claude-for-legal repository. Its internal-investigation skill provides sources checklist templates for HR matters (harassment, discrimination, retaliation), financial misconduct, executive misconduct and whistleblower matters. The first three have 11 items each, and the whistleblower template has 10.

All items share one shape: an `id`, a `source` description, a `status` that starts as `open`, and a `notes` field. The HR template begins this way:

```yaml
sources:
  - id: 1
    source: "Complainant interview"
    status: open
    notes: ""
```

The skill names coverage gaps, meaning sources never gathered, as one of two ways investigations fail, and it tracks what has and hasn't been gathered.